# Administrative controls added to Claude Code in May 2026

Three Claude Code releases in early May 2026 gave administrators more say over what a session may do and which settings count as policy.

**Unconditional blocks in auto mode.** Auto mode uses a classifier that evaluates Claude's actions against rules. Version 2.1.136 (May 8, 2026) added `settings.autoMode.hard_deny` for classifier rules that block unconditionally. A rule placed there blocked the action regardless of what the user intended, and allow exceptions did not override it. This is the place for a prohibition that should have no carve-outs.

**Which tiers join the policy merge.** An SDK host can supply `managedSettings`, which form the parent tier of settings. Version 2.1.133 (May 7, 2026) introduced `parentSettingsBehavior`, an admin-tier key that takes `'first-wins'` or `'merge'`. It let administrators opt those SDK `managedSettings` into the policy merge. Because the key sits in the admin tier, the choice belongs to the administrator.

**Channels for API key users.** In version 2.1.128 (May 4, 2026), the `--channels` flag began working with console authentication, meaning sign-in by API key. The change came with a condition: a console organization that uses managed settings must set `channelsEnabled: true` to enable it.

| Key | Version | Purpose |
|---|---|---|
| `settings.autoMode.hard_deny` | 2.1.136 | Classifier rules that always block |
| `parentSettingsBehavior` | 2.1.133 | Opt SDK `managedSettings` into the policy merge |
| `channelsEnabled: true` | 2.1.128 | Enable `--channels` for console orgs with managed settings |

Running `claude --version` shows the installed version, which tells you whether a machine is recent enough for each of these.